Someone in a Claude Enterprise organization who starts a task at their desk in the Claude desktop app doesn't have to finish it there. The task can be picked up on the web or on mobile. Moving work between devices this way is part of the new unified Claude experience, which combines chat and Cowork and is listed in admin settings as Chat and Cowork unified.